**Q: My understanding of a blackboard architecture is that one lead agent posts information and the other agents can only read it. Have I got that right?**

A: No, the access runs both ways for every agent. In Anthropic's "Building Effective AI Agents" guide, a blackboard architecture gives all agents the ability to read from and write to a central, shared knowledge repository, which acts as the group's collective memory. The guide classes it as a collaborative multi-agent pattern, meaning coordination comes from interactions among the agents and not from a supervisor. The central element in this design is the knowledge repository that the agents share.